Tomás runs several Claude Code sessions at once on Linux, with sandboxing and filesystem isolation on. `/status` lists leftover empty files under "Sandbox mask files left behind at write-deny paths," and he is about to delete them immediately.

He should wait. Mask files are 0-byte read-only placeholders at paths the sandbox denies writes to, and a placeholder that a sandbox is still using is a live part of its write protection. Before deleting, he quits every Claude Code session that can write where the listed files are. That means checking sessions:

- in the project that holds the files
- in a worktree of that project
- with that project added as a working directory

Background sessions count, and so does any session where `/status` showed the warning. He then waits for any command those sessions left running to finish, and only afterward deletes the files with `rm`.